**From a two-value verdict to an open answer: the range of Claude Platform offerings**

Products built with Claude differ widely in how much their end customers can request and receive. Claude Platform sorts them into two classes, promptable and non-promptable, according to what those customers can do. Looking at both extremes makes the cases between them easier to place.

The fraud check sits at the narrow extreme. A customer makes a purchase, and the system returns "Approved" or "declined." Its listed reason is limited instructions and output, and no other typical non-promptable example carries that combined reason.

Close to it are two products that are non-promptable because of fixed output. In expense categorization, a customer submits a transaction and gets back a category taken from the developer's list. With product descriptions, a customer browses a catalog and reads text written from the developer's product data.

At the wide extreme are assistants that accept open requests, which are typically promptable. A coding assistant produces code and explanations for any feature, fix, or script the customer describes. A general-purpose assistant lets customers ask anything and shows Claude's answers as written, and this holds even when it was built for a single profession such as architecture.

Some products can fall into either class, and a modest design choice decides which. Four choices of this kind move a product from non-promptable to promptable:

1. End customers can open a chat on a meeting recap and get open-ended output.
2. A support assistant will also write code or an essay on request.
3. A shopping assistant displays Claude's unrestricted replies next to its catalog listings.
4. A summarizer lets Claude follow instructions that the customer placed inside the file or episode.